The user-experience criteria in the Canopy build plan (`prompts/canopy/BUILD_PLAN.md`, in Anthropic's archived riv2025-long-horizon-coding-agent-demo repository) set two timing limits for the Canopy project management app. The initial page load must take under 2 seconds and be instant afterward, and switching views must take under 200ms. Keyboard-only usage has to be fully supported. Empty states should guide users to their next actions, and error messages should be helpful and actionable. On mobile and tablet the app must be responsive and functional, though those devices are not the primary target.